Retention and activation are the two measures for the beta rollout that brings Wondr Health's AI coach to real participants. That rollout is Phase 2 of the project. It follows Phase 1, whose scope was to prove the experience works before real participants were exposed to it, with internal Wondr employees doing the testing under adopted personas. The coach moving through these phases is Wonda, built on Claude with the engineering firm Blank Metal.